The ticket-triage skill, part of the customer-support plugin in Anthropic's knowledge-work-plugins GitHub repository, instructs Claude to categorize support tickets by root cause. Each ticket gets one primary category, such as Bug, Account or Feature request, and optionally a secondary one. If a customer can't log in because of a bug, the category is Bug, not Account. If a customer reports both a bug and a feature request, the bug takes the primary slot.